**`/v1/vaults/{vault_id}/credentials/{credential_id}` and its three methods**

`/v1/vaults/{vault_id}/credentials/{credential_id}` identifies one credential, meaning one secret inside a vault, in the Claude Managed Agents API (beta). Vaults are the stores in which Anthropic manages credentials for developers. On this path, `GET` runs GetCredential and returns the credential's metadata. `POST` runs UpdateCredential to update it, and `DELETE` runs DeleteCredential to delete it.

```
GET    /v1/vaults/{vault_id}/credentials/{credential_id}   # GetCredential
POST   /v1/vaults/{vault_id}/credentials/{credential_id}   # UpdateCredential
DELETE /v1/vaults/{vault_id}/credentials/{credential_id}   # DeleteCredential
```